**The five-letter code in a relayed approval**

A remote approver on a Claude Code channel has to send back a short code with the yes or no, because a verdict with an ID that Claude Code didn't issue is not accepted. The code has five lowercase letters, and `l` is left out of the alphabet to avoid confusion with `1` or `I` on a phone. Looking at the terminal won't reveal it, so the channel's MCP server must take it from the notification in its outbound handler and put it in the message. The code arrives as the `request_id` field of `notifications/claude/channel/permission_request`, part of the channels research preview.